Anthropic's claude.com changelog entry of June 9, 2026, titled "Call Claude from Apple's Foundation Models framework", announced a new Swift package. The package was released in beta. It lets developers call Claude from Apple's Foundation Models framework, and the announcement describes it as putting Claude behind the same API as Apple's on-device model.